**Decision guide: which pieces belong in your Claude plugin?**

A Claude plugin is the package you build to bring your product or workflow into Claude. It accepts an MCP connector, skills, an MCP App, commands, and agents in whatever mix you need, and a single one of them is enough for a complete plugin. The questions below help you choose.

**Does Claude have to reach your product or data?** If so, include an MCP connector. It points at an MCP server, which you must build and host yourself, so plan for that work. If Claude needs no such access, the plugin can go without a connector.

**Do you want interactive components to appear in the conversation?** Add an MCP App, which lets your connector's MCP server display interactive UI there. Leave it out if you don't want that UI, since this piece is optional.

**Is there a routine you want Claude to learn?** Write skills for it.

**Do you want to offer named actions?** Those are commands.

**Is there work that Claude should hand to a specialist?** Define an agent, which is a specialist Claude can delegate to.

One check comes before you settle on any answer. Chat, Cowork, and Claude Code do not all load the same parts of a plugin. Look up plugin feature support across platforms, and compare it with the surfaces where your users work, before you commit to a design.